In "Deploying AI from pilot to production," the guide by Anthropic and Accenture introduced on September 14, 2026, each of the seven considerations closes with two items. The first is a set of "work out" questions for the cross-functional team. The second is the ownership decisions that a CIO or business leader makes before the program advances.